In a streamed Claude API response where one model writes some text, declines, and another model takes over, that early text shows up in two token counts. It is output for the model that wrote it and input for the model that took over. A developer reconciling per-attempt numbers in `usage.iterations` should expect this overlap, which is how server-side fallback (beta) counts usage in a stream.